**What /eval-builder checks**

`/eval-builder`, a Claude Code command released in beta on December 14, 2026, lets developers check how the `/code-review` command performs on their own code. The evaluation draws on the developer's own repository and its past bugs. Anthropic gives one example of when to run it: after a bug slips through review.